Seeing what Claude changed got easier in the VS Code extension with Claude Code 2.1.334. For a pending edit or write, permission cards carry an "Open diff" link when the chat was opened from the session list, except in the new look. For a whole session, every file Claude edited can be opened together in a single diff tab. Two routes lead there: the changed-line count in the chat header and the command named "Review Session Changes".